**Is there a trash or undelete for remote sessions in the Compliance API?**

A Cowork cloud session disappeared from our list. I also assumed I could remove sessions myself with the same key.

**Answer:** Neither operation exists on these endpoints. The local and remote session endpoints, available to Claude Enterprise organizations, are read-only: they list sessions and return transcripts, and they can't delete a session of either kind. Remote sessions get deleted by other routes, for example when a user deletes the scheduled task whose run started one. After that, the remote session endpoints stop returning the session, its messages endpoint answers 404 Not Found, and the transcript is not recoverable through the Compliance API. Export transcripts that you need while they still exist.